**Building a "try a different approach from here" button. My plan: copy the history and tweak the system prompt for the copy.**

Copy the history, but leave the top-level `system` value alone. On Claude models with preserved thinking (Claude Opus 5.5, for example), editing it can invalidate the thinking that follows, which fails the Claude API's prefix check and can return a 400 error.

The new direction has two valid homes in the fork. One is the branch's first new user message. The other is a `role: "system"` message placed after that user message, on a model that accepts system messages.

If the button produces a conversation whose history differs from the original, the thinking can't come along. Begin that conversation from a summary of the earlier work instead.